**There are three different caching line items listed for Claude Opus 4.6. Can someone explain what each one is and how it relates to the normal input rate?**

Prompt caching prices writing to the cache separately from reading from it, and writes come in two durations. For Claude Opus 4.6, whose base input price is $5 per million tokens (MTok), the rates are:

- 5-minute cache write: $6.25 / MTok
- 1-hour cache write: $10 / MTok
- Cache read: $0.50 / MTok

Both writes cost more than ordinary input, and the 1-hour write is double the base rate. A read is 10% of the base input price. For a 100,000-token prompt, a 5-minute write is $0.625, a 1-hour write is $1.00, and a read is $0.05. The 10% ratio is not universal, since some other Claude models use lower percentages.